**"Extended" versus "adaptive" thinking on Claude models: two names for one feature, or is there a real difference?**

They differ in who sets the amount of thinking. Extended thinking is the manual mode found on earlier Claude models, where you supply `budget_tokens` yourself. The deprecated Claude Opus 4.5 uses this mode.

With adaptive thinking, the model decides how much to think, and you steer it through effort. The current lineup works this way. Adaptive thinking is always on for Claude Fable 5.2, Claude Opus 5.6 and Claude Sonnet 5.6. Claude Haiku 5.5 also uses adaptive thinking, though it isn't listed as always on. Moving from Claude Opus 4.5 to its recommended replacement, Claude Opus 5.6, is therefore a move from extended to adaptive thinking.